Debugging late in the day, a backend developer asks a Model Context Protocol (MCP) server for a single product spec and finds a list in the reply where she expected the document itself.

That shape is normal when reading an MCP resource, which is information that a server exposes for direct inclusion in prompts. The server returns a result with a `contents` list, and the resource sits inside it. Since a client typically needs only one resource at a time, her Python MCP client takes the first element:

```python
result = await self.session().read_resource(AnyUrl(uri))
resource = result.contents[0]
```

`AnyUrl` comes from pydantic and wraps the URI string. She then reads the spec's text from `resource.text` and its MIME type from `resource.mimeType`.